The review queue at an EV-charging network is cluttered with items that the security comparison could never have judged, and one control missing from today's results was quietly counted as passing.

The Compliance API's daily Security posture check sets such items aside before comparing stored attestation activities (logged sign-offs) with the response:

- An activity whose `action` is not `attested`, `changed`, `renewed`, `cleared`, or `lapsed` stays out of the whole check. Each new `action` value is flagged for review once.
- An entry whose `status` is `descriptive`, `not_applicable`, or `not_evaluated` is skipped. A run showing `not_evaluated` does not count for that control.
- An activity whose control has no entry in the response has nothing to compare. Report the control as not in the response, never as Passed (`passed`).